People who sign in to Claude Code with a Team or Enterprise login stopped being asked to approve settings fetched from Anthropic's API as of version 2.1.316 (October 31, 2026). A stored copy is treated differently: if it fails to verify, it is refused. Both rules were part of that release's change to server-managed settings.